**`error=access_denied` on the redirect URI**

`error=access_denied` takes the place of `code` when a user declines your app in Sign in with Claude (beta). An `error_description` accompanies it, and `iss` and `state` are still present:

```text
https://app.example.com/claude/callback?error=access_denied&error_description=the+user+declined+the+request&iss=https%3A%2F%2Fidentity.anthropic.com%2Fusers&state=RANDOM_STATE
```

The same error value also appears when the user can't approve the request. Stop the flow and say that the sign-in didn't complete, without concluding that the user chose to decline.